**We deploy on AWS, partly in GovCloud. Which AWS routes to Claude can pause and resume a turn?**

Resumable Messages is in beta, behind the `resumption-2026-10-08` header, on three AWS routes: Claude Platform on AWS, Amazon Bedrock, and Amazon Bedrock (bedrock-runtime). Both Bedrock options carry the same exclusion: the feature isn't available in AWS GovCloud. On bedrock-runtime there is a second restriction, since it works through InvokeModel only and not through Converse.

Outside AWS, the beta is also offered on the Claude API, on Microsoft Foundry, and on Claude Models on Google Cloud, in both the Anthropic managed and the Google managed variants.